**After a cert rotation, Claude Code's API calls picked up the new client certificate, but our telemetry collector still sees the old one. Bug?**

This is how the exporters work. Claude Code's OTLP telemetry exporters, the components that send telemetry to your collector, hold on to the client certificate they loaded the first time they were used. Replacing the mutual TLS (mTLS) files doesn't change that copy in a running session, even though API requests can switch to the new pair without a restart once Claude Code re-reads the files. To get the rotated certificate to the telemetry collector, restart Claude Code after the new certificate and key are in place.